Amara writes developer documentation. Some days she has a single question about an unfamiliar repository. For her main product, though, she opens a new Claude chat nearly every day and is tired of supplying the same code each time.

Claude's GitHub integration offers two destinations for repository content, and they match her two needs. A single conversation suits the one-off question: she adds the repository there and asks. A project suits the recurring work. In Claude, a project is a workspace where a set of chats share the same background documents, so files and folders she adds from her product's repository become project knowledge for those chats. The project must be private, meaning not shared with other people, for GitHub content to be added to it.